# Pull request template for a version-controlled Claude Tag Bundle list

Keeping the repositories that Claude can use from Slack in version control is one of the jobs that the Bundle repositories endpoints suit. They are part of the Claude Tag API, a beta for Claude Enterprise organizations. A Bundle has a write access list and a read-only list of GitHub repositories, and an update replaces each list that it sends. The author of a change to the list file answers these prompts.

**1. Does this change belong in the file?** The API fits version-controlled lists, pipeline grants and removals, and read-without-write access. A one-time change is made by editing the Bundle in claude.ai.

**2. When was the Bundle last read?** Compare the file with a new read. The update removes every repository absent from a list it sends, and that includes a repository that a colleague added in claude.ai after the read this change is based on.

**3. Has any listed repository been renamed?** Copy current names from the new read into the file. A former name left in place can give Claude access to another repository that has taken that name.

**4. If this removes a repository, which method applies?**
- A named entry: send its list without it.
- Every entry: send an empty list.
- A repository covered by an `owner/*` wildcard entry: replace the wildcard with the repositories to keep. This counts as adding them, so organizations with restricted changes can't do it.

**5. What access outlives the removal?** Check before merging. Another Bundle, for example, may still grant the same repository.